**Q: How do I get the workshop's briefing agent to remember that I like bullet points, so I'm not repeating it every run?**

That is Stage 3 of the Agent SDK workshop's guided demo, built on the Claude Agent SDK for Python. Flip the third switch in `config.py` and keep the other two on:

```python
ENABLE_TOOLS = True
ENABLE_SUBAGENTS = True
ENABLE_MEMORY = True
```

Run `./workshop demo`, say something like "I prefer bullet points over paragraphs," and watch for a `save_memory` tool call, which stores the preference. Then exit and run again. Before the agent starts, the console prints `Loaded memories from previous sessions:` with your saved note. The demo's agent, running `claude-sonnet-4-6`, should then honor the preference in its briefing without you repeating it.